The value `webhooks-2026-10-07` has to be present on any Claude API request that retrieves an organization webhook endpoint, or the response is `404`. It travels in the `anthropic-beta` header, whose type is an array of AnthropicBeta values. The version header is treated differently on this beta operation, Get Organization Webhook Endpoint: `anthropic-version` is a string that a request may leave out.